**Q: When does a fallback attempt drop my thinking settings and use the substitute model's own default?**

With the `server-side-fallback-2026-07-01` beta header on the Claude API's beta Messages API, an attempt on a `fallbacks` entry's `model` uses the thinking `type` that model uses when a request omits `thinking` in three cases. The first is when the entry leaves `thinking` out and the model doesn't support the request's thinking `type`; the exception is `between_tools`, which falls to `disabled` where the model supports it. The second is when neither the entry nor the request sets `thinking`. The third is when the entry sets it to `null`:

```json
"fallbacks": [{"model": "<substitute-model>", "thinking": null}]
```

The request's `thinking.display` still applies where the model allows it.